**What do I hand to the Java SDK to verify a Claude Managed Agents webhook? I've got the headers as a `Map<String, List<String>>` and was going to rebuild the JSON string from my parsed object.**

The headers are in the right shape, but don't rebuild the body. The beta `unwrap` method needs the request body exactly as received, never re-serialized. Wrap the header map in the SDK's `Headers` class and put both into `UnwrapWebhookParams`:

```java
import com.anthropic.core.UnwrapWebhookParams;
import com.anthropic.core.http.Headers;

var webhookEvent = client.beta().webhooks().unwrap(UnwrapWebhookParams.builder()
    .body(rawBody)
    .headers(Headers.builder().putAll(requestHeaders).build())
    .build());
```

`rawBody` is the untouched body and `requestHeaders` is your map. The call checks signature and timestamp and returns the parsed event, or throws `AnthropicWebhookException`.